Two separate code paths were sketched on the whiteboard at a podcast-hosting startup: one for Anthropic's ready-made document packages and another for the team's own show-notes package. An engineer wondered whether both were necessary.

One path is enough. Agent Skills come from two sources, pre-built Anthropic Skills and custom Skills that a developer uploads. Both need the code execution tool in the request's `tools` array, both use the same `container` structure in the Messages API, and both run in the same execution environment. They differ only in where they come from and how they are managed: Anthropic builds and maintains its Skills, while custom ones are handled through the Skills API.

These Python entries for the `skills` list have matching shapes:

```python
{"type": "anthropic", "skill_id": "docx", "version": "latest"}
{"type": "custom", "skill_id": "skill_01AbCdEfGhIjKlMnOpQrStUv", "version": "latest"}
```

A single helper function can build either entry.